**Leaving the chat so the server shuts down too**

Rania, a lab technician, runs a small terminal chatbot that talks to an instrument-log server, and she wants the server shut down before the program exits. Her chatbot is the TypeScript client from the Model Context Protocol (MCP) tutorial "Build an MCP client", which launches an MCP server and lets Claude call its tools.

The key she needs is Ctrl-D. It closes the input, which ends the chat loop, so the client shuts the server down and then exits. Ctrl-C behaves differently: it stops the client at once, through `rl.on("SIGINT", () => process.exit(130))`.

The shutdown work lives in the client's `cleanup()` method, which closes the MCP connection:

```typescript
async cleanup() {
  await this.mcp.close();
}
```

`main()` calls `cleanup()` in its `finally` block once the chat loop has ended.